`thinking` is not a field on an agent in Claude Managed Agents. As a result, Managed Agents has no place for the display setting that reveals progress updates, the short notes Claude writes between tool calls. That beta setting, `thinking.display` with the value `"updates"`, is available on the Messages API alone. For an agent that runs in Managed Agents, session events are the way to follow progress.